A privacy program manager has a finished assessment in hand and is unsure who gets what next. The pia-generation skill in Anthropic's privacy-legal plugin defines three handoffs for a Privacy Impact Assessment (PIA). The product team receives a conditions list with owners and deadlines. The skill rejects "improve security" as a condition and offers this instead: "add audit logging to the admin panel's location lookup, owner: [eng lead], before launch." If the PIA uncovered an inconsistency with the privacy policy, the reg-gap-analysis skill takes over tracking the policy update. Sign-off goes to whoever the team's configuration says approves PIAs, as recorded in:

```
~/.claude/plugins/config/claude-for-legal/privacy-legal/CLAUDE.md
```

With those three routes, the manager can send engineering its tasks, get the policy change tracked and route the document to its approver.